**How Claude Code moves through a task**

Every task in Claude Code follows the same pattern. Claude first collects context, then acts, then checks what happened, and it goes around again until the work is finished. Whatever a tool returns feeds into the choice of the following step. A user who wants a different direction doesn't have to wait for the end, because interrupting is possible at any moment. This repeating cycle is known as the agentic loop.